**When exactly can I call GetMeetingAudioController in the Zoom Windows Meeting SDK? Mine keeps coming back null.**

Call it only after the meeting reaches the `MEETING_STATUS_INMEETING` status. The Windows Meeting SDK authentication guide in the partner-built Zoom plugin, part of Anthropic's knowledge-work-plugins repository, describes three periods for meeting controllers such as the audio, video and chat controllers. Before `MEETING_STATUS_INMEETING`, they are not available and the getter calls return `nullptr`. Once that status arrives, they are safe to use. After `MEETING_STATUS_ENDED`, the pointers are invalid, so a controller fetched earlier should not be used any more. The status is delivered through the `onMeetingStatusChanged` callback of an `IMeetingServiceEvent` listener. A null result from `GetMeetingAudioController()` fits a call made too early.